The mobile simulator action event in Claude Code's OpenTelemetry export is an exception to the default of leaving tool arguments out. It includes some arguments whether or not `OTEL_LOG_TOOL_DETAILS` is set. For example, `sdk_host.url` holds a URL's host and path, and `sdk_host.bundle_id` holds an app's bundle identifier. Configure the telemetry backend to filter or redact these attributes as needed.